Extra care in cross-matter settings is what the heightened confidentiality level prompts in Anthropic's claude-for-legal product-legal plugin; the other two levels are standard and clean-team. A new matter is also classified by type, and six options are given for product-legal: launch, feature review, marketing claim review, risk deep dive, product area (standing) or other. Both choices are made during the intake that the `matter-workspace` skill runs when a matter is created.